research-landscape is the skill in the OpenAlex plugin for Claude that maps who works on a research topic. Using the OpenAlex index of scholarly research, it covers the leading authors, institutions, countries, journals and funders, as well as how output has grown. It is meant for cases such as a user asking who publishes most on something.